**Comparison: the eight Visier tools, sorted two ways**

The Visier integration, which can be added to Claude from the Claude marketplace (claude.com/marketplace/plugins/visier), is offered as a way to find people, productivity and business impact insights. Its listing names eight tools. They are easier to remember when the names are sorted first by opening verb and then by subject.

*By opening verb*

- Six names start with `search`: `search_metrics`, `search_analytic_objects`, `search_dimensions_for_metric`, `search_dimensions_for_analytic_object`, `search_filter_dimension_members` and `search_analytic_object_properties`.
- One starts with `aggregate`: `aggregate_metric_values`.
- One starts with `list`: `list_analytic_object_property_values`.

*By subject named*

| Subject in the name | Count | Tools |
|---|---|---|
| Metric | 3 | `search_metrics`, `search_dimensions_for_metric`, `aggregate_metric_values` |
| Analytic object | 4 | `search_analytic_objects`, `search_dimensions_for_analytic_object`, `search_analytic_object_properties`, `list_analytic_object_property_values` |
| Neither | 1 | `search_filter_dimension_members` |

Two patterns show up across the sorts. The dimension search comes as a pair, with one name ending in `for_metric` and the other in `for_analytic_object`. Also, the only two tools that do not begin with `search` both end in `values`, one on the metric side and one on the analytic object side.

The tool names are general, while the listing's description of results is topical. Visier's marketplace entry says that the integration yields insights on employee satisfaction, on work performance, on the retention of key team members, and on attrition predictions. None of those four topics appears in a tool name.